Farah, who administers Claude Code for a design agency, tried to block employees' own add-ons. She copied the short id `sec-default@builtin` from one setting into another, deployed the file, and the add-ons kept running.

The id is the problem. Those add-ons are mods, plugins that run code inside Claude Code, and they are policed by the built-in guard, a policy mod loaded ahead of users' mods. Claude Code reads the guard's options only from managed settings under `pluginConfigs`, keyed by exactly `cc-plugin-sec-default@builtin`. The shorter form is also accepted in `prependPlugins`, the list of mods that run ahead of users' mods, but `pluginConfigs` doesn't accept it. The corrected keys:

```json
{
  "prependPlugins": ["acme-guard@acme-tools", "sec-default@builtin"],
  "pluginConfigs": {
    "cc-plugin-sec-default@builtin": {
      "options": { "allowManagedModsOnly": true }
    }
  }
}
```

Here `acme-guard@acme-tools` stands for her agency's own mod.